On Claude Enterprise, customer-managed encryption keys (CMEK) let Anthropic encrypt certain data at rest with a key that the organization creates and controls in its own cloud. Setting it up requires the Owner or the Primary Owner role. The organization can hold the key in whichever of three services it chooses: AWS KMS, Google Cloud KMS, or Azure Key Vault.